**Q: I started something locally in the Claude Desktop Code tab and it's taking far longer than I expected. Can I hand it off to the cloud without explaining everything again?**

Yes. Open the **⋯** menu after the session title, or on the session's row in the sidebar, and select **Continue in cloud**. This starts a cloud session with your conversation carried over as a summary.

Read the dialog before you confirm. It states whether your files move too, and whether the original session is archived once the cloud one is ready. Sessions that run over SSH or in WSL can't be moved this way.